Tomás maintains internal finance tools and has been asked to prototype an automated expense checker that hands unclear claims to a person. He wants ready-made test data so that he does not have to write a rulebook and fake claims from scratch.

Anthropic's claude-cookbooks repository on GitHub includes such a set in the folder `managed_agents/example_data/gate`. It belongs to the cookbooks for Claude Managed Agents, Anthropic's hosted runtime for stateful, tool-using agents, and supports an example titled "Gate, expense approver". Two pieces are there: `policy.yaml`, the expense policy, and `inbox/receipts.jsonl`, which holds twelve sample receipts. Both are used by `CMA_gate_human_in_the_loop.py`.

The pair suits Tomás because the example's agent classifies each receipt against the policy, so the folder supplies the rules together with the claims to be judged by them. He can read `policy.yaml` first and then compare the twelve receipts with it.